# Claude Duet: Questions About Access, Accounts and Control

**Is Claude Duet part of the Claude app?**
No. Claude Duet, a proactive agent in research preview, and the Claude app are two separate apps. It is the same Claude in both.

**Which devices does Claude Duet run on?**
It is a standalone app for iOS and Android. Someone working on a computer can open it on the web at claude.ai.

**How does a person get access?**
Anyone without access joins the waitlist, and availability depends on plan and country. When their turn comes, they open the invitation email on their phone and follow the setup steps for iPhone or Android.

**Which account is used to sign in?**
The person signs in with the Claude account they already use.

**Can Claude Duet use what is already configured in Claude?**
Yes. Claude Duet runs on the person's Claude account, which gives it access to the memory, skills and connectors already set up there.

**Can it act in connected apps, or only read from them?**
It can get things done in the apps a person connects. It is built to check in before taking important actions, such as sending an email or making a purchase.

**Does it always ask before acting?**
No, it won't always ask first. Running a task that the person has scheduled is one example of when it may go ahead without checking.

**How does a person limit what it can do in an app?**
They can turn off a connector's tools in their connector settings.